**How to add the coverage and advisory agents to Claude Cowork**

Anthropic's Claude for Financial Services repository (anthropics/financial-services) groups two agents under coverage and advisory. The Pitch Agent works end to end from comps (comparable companies), precedents and an LBO (leveraged buyout) analysis to a branded pitch deck. The Meeting Prep Agent produces a briefing pack before every client meeting. These steps install them in Claude Cowork.

1. Open **Settings → Plugins → Add plugin** in Cowork.
2. Choose one of two methods.
   - Paste the repository URL, `https://github.com/anthropics/financial-services`, and then pick the agents and verticals you want from the marketplace list.
   - Zip any directory under `plugins/` and upload the zip. For the Pitch Agent, the directory is `plugins/agent-plugins/pitch-agent/`.
3. Skip any separate search for the agent's skills. An agent plugin in this repository is self-contained and bundles the skills that it uses, so installing the agent is all you need.
4. Look for the results of the installation. Agents appear in Cowork dispatch, skills fire automatically when they are relevant, and slash commands such as `/comps`, `/dcf`, `/earnings` and `/ic-memo` are available in your session.
5. Adjust the agent to your firm. Each agent takes its name from the workflow it runs, and the README describes the agents as starting points: install the ones that match your work, then tune the prompts, skills and connectors to the way your firm does it.